Maintainers of an open-source charting library once got too many comments from their review bot, so they added "don't nitpick" to its prompt. With Claude Sonnet 5 behind the bot, small but real bugs, such as an off-by-one in an axis label, now pass without comment.

Claude Sonnet 5 might take review instructions like "don't nitpick," "be conservative," or "only report high-severity issues" more faithfully than earlier models did. It might dig through the code just as thoroughly and spot the bug, then leave it out of the report after judging that it falls under the bar the prompt set. The visible pattern is equal depth of investigation with fewer findings reported, especially for lower-severity bugs. The maintainers can fix this in the prompt, either by asking for every finding or by replacing the vague phrase with a concrete reporting threshold.